Reading traffic logs for a bird-identification service in C#, an engineer sees the same backup model called twice in a row after one declined, non-streaming Claude request. It happens only for the backup entry that also overrides `speed`.

This is how the client-side refusal fallback middleware (beta) handles a 400 error on a retry that carried a credit token, the token a refusal can include. C#'s `BetaRefusalFallbackHandler` sends the retry once more without the token, provided that the entry has fields other than `model`. The entry with `speed` meets that condition. An entry with only `model` doesn't, so after its error the handler moves to the next entry.

Go and PHP have no condition on entry fields. After a 400 error, any non-streaming retry that had a token is resent once without it, and a remaining error is raised.